The watchlist in the Polywhaler plugin for Claude holds the prediction market wallets that the user follows, and it shows where those wallets agree. Claude can also follow and unfollow wallets on the user's behalf. That ability is conditional: it applies only if the user allows it when connecting the plugin. The watchlist is the one exception to the plugin's read-only tools.